The `user_actor` variant of `actor` in the Claude Compliance API Activity Feed represents someone signed in to claude.ai or the Claude Console. It has four key fields:

```json
{
  "type": "user_actor",
  "email_address": "user@example.com",
  "user_id": "user_01TuVwXyZaBcDeFgH2JkLmN4",
  "ip_address": "192.0.2.34",
  "user_agent": "Mozilla/5.0..."
}
```

The label is not proof of a personal action. A process that Anthropic runs on that user's behalf may be recorded under the same `user_actor` instead of under `system_actor`.